**What you supply when the CLI claims the work**

You can let Anthropic's `ant` CLI claim Claude Managed Agents (beta) work while you control how each self-hosted sandbox starts. Two pieces come from you. One is an image whose entrypoint is `ant beta:worker run`. The other is a script that hands the session details to a new sandbox. With both ready, run `ant beta:worker poll --on-work ./spawn.sh` on the host, and every claimed work item triggers a single call to your script. This arrangement is the spawn-script setup for running one sandbox per session.